**Code Review for Claude Code: how findings are posted**

Code Review for Claude Code deduplicates its findings, ranks them by severity, and posts them as inline comments on the specific lines of a GitHub pull request (PR) where issues were found. Each finding has a collapsible extended reasoning section, which expands to show why Claude flagged the issue and how it verified the problem. When a review finds no issues, Claude posts a short confirmation comment on the PR. The feature is for Team and Enterprise plans without zero data retention.